Every failure in a freight broker's session-export log carries the same label, `503 overloaded_error`. Some clear within seconds and others last much longer, and the developer wants to split them into separate buckets.

The Claude Compliance API's local session endpoints, which cover sessions that run on users' machines, return four different 503 conditions under that single type. The usual rule is to match on status code and `error.type` because messages might be reworded, but here the type cannot separate the cases. The `message` text has to be read:

| Phrase in the message | Condition |
| --- | --- |
| `index is temporarily unavailable` | Listings are briefly unavailable |
| `Captured content` | Transcript content cannot be returned right now |
| `retention overrides` | A retention or data-handling setting could not be evaluated yet |
| `tags of one or more sessions` | Session tags cannot be read |

Logging the message beside the type gives the developer the four buckets.